A calendar reminder tells an accounting supervisor to check whether new actuals have arrived and, if so, to start the variance draft. Claude Cowork can do that check itself with a scheduled task. She types `/schedule` in the prompt, or opens Scheduled in the Cowork sidebar, and describes when the skill should run:

```
/schedule Every Monday at 9am, if a new actuals file is in FY26-Close, run /variance-analysis against it and write the draft to that folder.
```

Here `FY26-Close` is her close folder and `/variance-analysis` is the Finance plugin skill that her team has customized. The task is set for every Monday at 9:00am. When a new actuals file is present, the skill runs against it automatically and the draft commentary is written to the same folder.